# Briefing: How the Zoom Plugin Routes Token and Scope Problems

**Subject.** The Zoom plugin is a partner-built Claude plugin kept in Anthropic's knowledge-work-plugins GitHub repository. Its general skill holds a use-case guide, "Token and Scope Troubleshooting", at `skills/general/use-cases/token-and-scope-troubleshooting.md`.

**Why the guide exists.** By the guide's own account, errors involving tokens and scopes (the permissions a token carries) are the most common failure mode across Zoom REST API integrations and SDK backends. Its title carries the label "Highest-Frequency Pattern".

**Skills and their order.** The guide assigns the work to three of the plugin's skills.

| Order | Skill | Purpose |
|---|---|---|
| 1 | zoom-oauth | Establishes which grant type is being used and why |
| 2 | zoom-rest-api | Connects the failing endpoint to its required scopes and app type |
| 3 | zoom-webhooks (optional) | Confirms that webhook requests are validated correctly |

The first two skills are the core of the process, and only zoom-webhooks is marked optional.

**Rule on scopes.** The guide forbids guessing. An endpoint's required scopes are to be read from the `zoom-rest-api` references. Strategies for role-based access control (RBAC) and for scope validation come from a separate file, `general/references/authorization-patterns.md`.

**Warning on app types.** Scopes are one of two things that zoom-rest-api ties to an endpoint, and app type is the other. The guide cautions that some endpoints are not usable with some token types, and it tells developers to validate that the endpoint in question supports the type of app they have built.